**Taking inventory of added context**

Kwame runs developer tooling for a game studio. After editing a file by hand in the middle of a session, he sees Claude mention that the file changed since it last edited it. Curious, he decides to list what Claude Code tells the model beyond what developers type.

Much of that arrives as system reminders, messages that Claude Code adds to the conversation for context. These items all reach Claude that way:

- CLAUDE.md files
- The instructions of the output style
- Text a hook returns as `additionalContext`
- The list of available skills
- A note that a file Claude edited earlier has since changed on disk
- The commit and pull request attribution lines

The fifth item explains what Kwame saw. If he wants his studio's hook to supply context, it returns the text as `additionalContext`, and Claude Code inserts the reminder.